Priya's inventory assistant prints Claude's reply as it is generated. When Claude decides to call her stock lookup tool, her code looks for text in the incoming piece, finds none and crashes.

Claude API streaming sent two types of content block delta, according to the Claude Cookbook guide "Retrieval augmented generation" (July 2, 2024, written for older Claude 3 models). A delta is one incremental update to a block of content. Text deltas carried text strings. Input JSON deltas carried pieces of a tool's input JSON object in a `partial_json` field.

Priya needs two branches. Text deltas can go to the screen. The `partial_json` strings are fragments, so she accumulates them and parses the complete JSON once the `content_block_stop` event arrives, using Pydantic or SDK helpers.